Twice this quarter, Felipe has spotted a live API key pasted into source code while skimming a diff. He wants Claude Code to be warned right after such a key is written, without paying for a model call each time.

The security-guidance plugin for Claude Code scans new content whenever Claude writes to a file, and Felipe can add regex or substring rules to that per-edit check. He creates `.claude/security-patterns.yaml` with a top-level `patterns:` list:

```yaml
patterns:
  - rule_name: internal_api_key
    substrings: ["sk_live_", "AKIA"]
    reminder: "Hardcoded API key prefix. Load credentials from the secret manager."
```

The rule runs as a deterministic string match alongside the built-in patterns and adds no usage cost. The check runs after the edit lands, so it warns Claude and does not block the write. The YAML file needs PyYAML to be importable.